**Q: Who spoke for Bain about the Anthropic partnership, and how did they describe it?**

Philippe d'Arabian, Executive Vice President and Global Head of Partnerships at Bain & Company, spoke for the firm in the August 25, 2026 announcement. He framed the partnership as a pairing of what each side brings, technology from Anthropic and expertise from Bain. In his words: "Our partnership with Anthropic brings together its frontier AI technology with Bain's deep strategic and industry expertise to help clients turn the potential of AI into meaningful business results."